Lena, a creative director at a sportswear label, has her brand documents gathered in one folder and Claude Cowork open, but she has rewritten her opening request three times. She wants one command that colleagues can reuse and that turns down work breaking the rules.

With the folder selected in Cowork's chat bar, she can send this prompt to create a shared skill:

```
Turn the brand docs in this folder into a shared skill called /on-brand. The skill should enforce our color tokens, typography, spacing, and voice rules on any content or UI it generates, and refuse off-brand patterns with a short reason.
```

The prompt points Claude at her own docs, names the output as a reusable command, lists the parts of the brand to cover, and defines what happens when a request is off-brand.